A knowledge manager's catalog shows several saved revisions of a Claude-built page, and she cannot tell which one colleagues see. List Code Artifacts in Anthropic's Compliance API (`GET /v1/compliance/apps/code/artifacts`) answers this. Each entry in an Artifact's `versions` array holds `id`, `created_at` and `name`. In the example response, `published_version_id` matches the entry's opaque `id`:

```json
{
  "published_version_id": "1741803761-9f3a",
  "versions": [
    {
      "id": "1741803761-9f3a",
      "created_at": "2025-03-12T18:22:41.123456Z",
      "name": "Team dashboard"
    }
  ]
}
```

`published_version_id` names the version a non-owner would render when `read_mode` permits: the version the owner pinned for them, otherwise the owner's latest. `versions` holds metadata only, for up to roughly 20 recent versions. For a Claude Doc or a Claude Sheet, `versions` is empty and `published_version_id` is null.